Claude Managed Agents (beta) offers two kinds of sandbox for agent sessions. Its cloud infrastructure provides secure sandboxes that come with preinstalled packages and network access. Self-hosted sandboxes run on infrastructure that the customer controls, and they exist for workloads with compliance or data-residency requirements. Which kind a session uses is set by its environment, the configuration for where sessions run.